The Organization settings page of the Claude Console, found at `platform.claude.com/settings/organization`, is where an individual account sets up an organization. This step is a prerequisite for anyone on an individual Console account who wants an Admin API key, because individual accounts can't create one. An Admin API key is one of the credentials that authenticate requests to the Claude Code Analytics API, which serves daily aggregated Claude Code usage metrics.